Sofia, a freelance developer, uses Claude Code by typing a request, waiting for the reply and typing the next one. She suspects there are other ways to arrange the work than this constant back-and-forth, but she lacks the vocabulary to search for them.

The subject she wants is loop design. Claude Code runs an agentic loop: Claude evaluates a prompt, calls tools, receives the results and repeats until the task is complete. Loops designed in Claude Code range from turn-based loops to goal-based and proactive loops. The blog guide "Loop engineering: getting started with loops", at https://claude.com/blog/getting-started-with-loops, is a practical guide to designing them across that range.

If Sofia first wants the broader concept of the agentic loop, independent of the Claude Agent SDK, "How Claude Code works" gives that picture.